macOS screenshots are a common source of trouble in Claude browser use, Anthropic warns in its May 13, 2026 guide "Best practices for computer and browser use with Claude." They are often captured with a device pixel ratio of 2. As a result, a developer can end up with images that are 2x the resolution of the screen coordinates. Anthropic includes this warning in its list of resolutions to avoid.